An instruction that expires by itself as soon as the conversation gains another user message can be written directly into a Claude API request. The developer adds an entry to `messages` in this shape:

```json
{"role": "system", "content": "...", "clear_at": "next_user_message"}
```

Once a later user message follows it, the API clears that entry. Entries of this kind are known as turn-scoped system messages. They are a beta feature, so the request also has to carry the beta header `mid-conversation-system-clear-at-2026-08-21`.